**Decision guide: where to look in a Claude Messages API response**

A streamed reply from the Messages API is built from six event types, collectively `RawMessageStreamEvent`: `message_start`, `content_block_start`, `content_block_delta`, `content_block_stop`, `message_delta` and `message_stop`. The right place to read depends on the question.

**"Which tier handled my request?"**
Read `service_tier` in the Message object's `usage`. It shows `"priority"`, `"standard"` or `"batch"`, and it may be null.

**"Did the request run in fast mode?"**
Read `usage.speed` in the same object. It reports the inference speed mode as `"fast"` or `"standard"`, and null is also possible. Don't use `service_tier` for this question, since `"fast"` is not one of its values.

**"How many web searches or fetches happened?"**
Read `usage.server_tool_use`. When it isn't null, it holds `web_search_requests` and `web_fetch_requests`, both with a default of 0.

**"What does this passage cite?"**
In a stream, look for a `content_block_delta` event whose `delta` has the type `citations_delta`. Its `citation` field is one of five objects, and display code needs to accept all that it can receive:

- CitationCharLocation
- CitationPageLocation
- CitationContentBlockLocation
- CitationsWebSearchResultLocation
- CitationsSearchResultLocation

**"Where is the Message object in a stream?"**
Take it from the `message` field of `message_start`. Its `stop_reason` is null in that event.

**"Is there anything to read in `message_stop`?"**
Only the `type`. Code that looks there for a message or for token counts finds neither.